Four values describe a piece of customer feedback in this Python SDK example for the Claude API: which category it belongs to, a confidence score, a set of tags, and its sentiment. Each value needs a type, so the category and sentiment are declared as text, the score as a floating-point number, and the tags as a list of text values.

```python
from pydantic import BaseModel


class Classification(BaseModel):
    category: str
    confidence: float
    tags: list[str]
    sentiment: str
```

That declaration is a Pydantic model named `Classification`. It describes the result for structured outputs, the feature that makes Claude's reply match a JSON schema on supported models like `claude-opus-5-6`.